# Help desk Q&A: reading error text from the Claude for M365 add-ins

These answers cover Claude for Excel, PowerPoint, Word and Outlook when they connect through an LLM gateway (a service that routes requests to your chosen provider), Amazon Bedrock, Vertex AI or Microsoft Foundry.

**A user reports "Something went wrong with your request". Who rejected it?**
The gateway or the cloud provider did. This is the 400 error, and the gateway or provider logs have further detail.

**How does the user show me the real upstream message?**
Next to the error is a Copy error details option or a copy icon. After selecting it, the user finds the gateway's or provider's own message under `Raw error`. This applies to 401 errors as well as 400 errors.

**What do "Authentication failed" and "Invalid authentication token" mean?**
Both mean the same as 401 Unauthorized: the auth token is invalid or has expired. A user on a gateway should confirm the token with the IT team.

**Can the 401 wording tell me how the user connects?**
It narrows it down, because the chat pane text depends on the connection:

| Chat pane text | Connection |
| - | - |
| "Your organization's gateway didn't allow this request (HTTP 401)." | LLM gateway |
| "Your organization's Foundry setup didn't allow this request (HTTP 401)." | Foundry |
| "Your organization's Vertex gateway didn't allow this request (HTTP 401)." | Vertex AI with `gcp_base_url` |
| "Authentication failed. Please sign out and sign back in." | Any other connection |

**Should I tell the user to follow that last message right away?**
Check the token and configuration first, since logging out deletes saved Outlook conversations.